Following instructions and being helpful are not abilities that a language model has from pretraining alone. Further training turns the basic language model into a helpful AI assistant that is more capable and aligned with human needs. According to the evaluation output in the Claude Cookbook's retrieval augmented generation (RAG) guide of July 2, 2024, fine-tuning and RLHF performed that transformation for the Claude model served through the API.